**Q: Does an MCP extension have to reach Stable before it can become part of the core spec? And must core copy it exactly?**

Neither is required. Under SEP-3392, the Model Context Protocol's Extension Lifecycle process (created 2026-09-25), a proposal to promote an extension to Core MAY come from a Beta extension or from a Stable one. The vehicle is a Standards Track SEP, reviewed like any other, and it MUST cite the extension's repository and location.

The behavior that lands in the core protocol MAY differ from what the extension specified. When it does, the promoting SEP MUST define those differences, so that each protocol revision has exactly one defined behavior. If you implemented the extension, read that SEP's differences before assuming your code already matches the core feature.